"Do we lose type checking on the whole request if one field is untyped?" The question comes up in a design review for a summer camp registration assistant that calls the Claude API from Go. The proposal on the table replaces the typed request with a generic map.

That replacement is unnecessary, because one Anthropic Go SDK call can carry typed parameters and undocumented ones together. Known fields stay in the params struct, and the `option.WithJSONSet()` request option adds the rest to the JSON body. The `Foo` types below are made up to show the pattern:

```go
params := FooNewParams{
	ID: "id_xxxx",
	Data: FooNewParamsData{
		FirstName: anthropic.String("John"),
	},
}
client.Foo.New(context.Background(), params, option.WithJSONSet("data.last_name", "Doe"))
```

`ID` and `FirstName` are set through the struct. The option's first argument is an sjson path, `data.last_name`, which adds the untyped field inside the `data` object.